# Previewing host-supplied policy settings (TypeScript Agent SDK)

A host application that embeds the TypeScript Agent SDK and supplies its own policy-tier settings can include them in a Claude Code settings preview. They are treated by the rules that govern `managedSettings` in `Options`. The preview may still show settings that a live session would drop, since a configured `policyHelper` (an admin-configured subprocess) is not executed. In the alpha `resolveSettings()` function, these settings go in `options.managedSettings`.

```typescript
import { resolveSettings } from "@anthropic-ai/claude-agent-sdk";

// policy is the host's Settings object
const { effective } = await resolveSettings({
  cwd: "/path/to/project",
  managedSettings: policy,
});
```